When members of a Team or Enterprise organization see chat and Claude Cowork as two separate options, their organization has not turned on **Chat and Cowork unified**. Where that is turned on, they have the new Claude experience, in which chat and Cowork are combined. For Pro, Max, and Ultra subscribers, the same combined experience is rolling out.